Anil builds a remote MCP (Model Context Protocol) server for his company's analytics service. It signs users in with OAuth, and its authorization setup does not offer Dynamic Client Registration. He has been considering adding registration support solely so that colleagues can connect from Claude Code.

Claude Code 2.1.81, released March 20, 2026, opened another route. It updated MCP OAuth to support Client ID Metadata Document, abbreviated CIMD and also identified as SEP-991, for servers without Dynamic Client Registration.

Anil can use CIMD for his server rather than build Dynamic Client Registration. On the client side, his colleagues need Claude Code 2.1.81 or later, and each of them can check with:

```bash
claude --version
```